A junior reconciler at a market-making firm suggests adding up all of a wallet's ether first and comparing one total, since it seems simpler. His manager asks whether anything is lost that way.

The tres-asset-balance-validation skill, in the TRES Finance plugin for Claude Code, explains why it avoids this when validating TRES Finance balances against DeBank. Blindly aggregating native token balances across chains before comparing creates false discrepancies. If Ethereum ETH matches perfectly but Arbitrum ETH has a gap, the combined figure masks the Ethereum match and produces a single misleading delta. Per-chain matching, which pairs each TRES balance with the DeBank entry of the same symbol and chain, preserves granularity and makes it easy to identify exactly which chain is out of sync. The skill reserves aggregation for cases where DeBank returns fewer entries than TRES for a symbol.